Late in a sprint, the engineer behind a veterinary clinic's appointment assistant has a dozen browser tabs of API pages open. She reads a parameter in one tab, retypes it for Claude in another, and wishes Claude simply had the current reference while helping her code.

The `claude-api` skill does this job. It is an open-source Agent Skill that supplies Claude with detailed, up-to-date API reference material, SDK documentation and best practices. Its material covers two Anthropic surfaces, the Messages API and Claude Managed Agents (beta), so it serves her whether the assistant makes direct requests or runs as an Anthropic-hosted agent.

Claude Code ships with the skill, so nothing needs installing there. She can ask Claude to help build the assistant with the Claude API, which activates the skill automatically, or invoke it herself:

```text
/claude-api
```